**Q: How do I limit which geographies a Claude API Workspace may use for inference?**

Send a `data_residency` object to the Update Workspace endpoint (`POST /v1/organizations/workspaces/{workspace_id}`). That object holds the Workspace's data residency configuration, and its `allowed_inference_geos` field declares which inference geos are permitted. The field takes one of two forms: an array of specific geos, chosen from `"global"` and `"us"`, or the string `"unrestricted"`, which allows all geos.

```json
{
  "data_residency": {
    "allowed_inference_geos": ["us"],
    "default_inference_geo": "us"
  }
}
```

The example also sets `default_inference_geo`, the geo applied when requests omit the parameter, because it must be a member of the allowed list unless the allowed value is `"unrestricted"`.